Booking a doctor's visit without leaving a Claude chat involves a few steps: saying what care is wanted, looking through doctors who are in-network and taking new patients, weighing the ratings that real patients have given, viewing open appointments, and making the booking. The plugin that supports this sequence is Zocdoc, as described in its listing in the Claude marketplace.